Following sub-agents from inside VS Code got two additions in Claude Code 2.1.269, dated September 11, 2026. In Focus view, subagents that were still running showed live progress rows beneath the tool-call groups. To inspect an agent's card, read its transcript without being able to edit it, or use Stop agent, a user clicked through the "N agents" pill in the footer, which opened the agent map.